**Q: I'm new to `/ship` in Claude Code. It only runs code that I wrote, doesn't it?**

No. During a watch, the ongoing work that Claude does on your pull request after `/ship` or `/steward`, other people's code can run on your computer with your credentials. Claude can merge the base branch into yours, including scripts that run by themselves, and Claude is instructed to merge in other people's pushes to your branch.

One safeguard covers configuration: if Claude Code sees that such a merge would change its settings, `.mcp.json`, or git's config files, Claude leaves that merge to you. Run a watch only where you trust everyone who can merge to the base branch or push to your branch.